**MCP tunnels cannot supply HIPAA eligibility**

MCP tunnels, the research preview on Claude Platform that routes Claude's calls to private Model Context Protocol (MCP) servers, are marked "Not eligible" for HIPAA. The applicable endpoint is `/v1/tunnels`. The consequence is direct: an application that has to be HIPAA eligible cannot count on this feature for that eligibility. Zero data retention (ZDR), the other data handling program listed for MCP tunnels, carries the same "Not eligible" status.